**Turning off or pre-approving a single Gmail tool in Claude**

To shut off one of Claude's Gmail tools, select **Blocked** for it. To let Claude use a tool without asking, select **Always allow**, which stays in effect until you return the tool to **Needs approval**, where change-making tools begin. That starting value doesn't guarantee a prompt in the **Auto** permission mode. All three choices sit on the **Gmail** page of your connectors list (claude.ai/customize/connectors/yours), under **Tool permissions**.